Connectors allow Claude to work with tools such as a user's apps and databases. Web-based connectors, including Google Drive and Slack, work wherever Claude is being used, whether on the web, desktop, or mobile. On mobile, Claude can additionally connect to device-specific apps such as Maps and iMessage.